**Q: My harness saves user and assistant turns to the database, but system messages injected mid-conversation are added on the fly and never stored. Sub-agents work the same way. Is that a problem?**

It is a problem on Claude models with preserved thinking, where the Claude API checks every thinking block against the messages that preceded it. A mid-conversation `role: "system"` message becomes part of that record once sent. If your next request omits it, the history has changed, and thinking produced after that point is no longer valid.

Save each such message with the transcript and replay it unchanged on later requests. The rule applies to any mid-conversation system message, whether it is a plain one or a turn-scoped reminder. Sub-agent transcripts are included, so their storage path needs the same fix.